**Procurement says the Google Cloud setup will just attach to the Anthropic org we have today, and our discount can be sorted out afterward. True?**

Neither part holds for Claude Models on Google Cloud (Anthropic managed). Setup creates a new Anthropic organization for your Google Cloud project. It stands apart from every Anthropic organization your company already has, and a Claude Enterprise organization is no exception. You end up with an additional organization alongside the existing one.

The discount needs attention first. Discounts can't be applied to past usage, so anything you consume before the discount is in place won't receive it later. Contact your Anthropic account representative or your Google Cloud account representative before anyone begins the setup steps.